**When `rate_limits` is present in Claude Code status line input**

`rate_limits`, the object in Claude Code's status line JSON that reports subscription usage or gateway spend, is not always sent. Two conditions apply. The user must be a claude.ai Pro, Max, or Ultra subscriber, or be behind a Claude apps gateway with spend limits. In addition, the first API response must already have arrived. A status line script, which reads this JSON on stdin and prints the bar at the bottom of Claude Code, should therefore handle the absent fields gracefully.